After a custom tool runs for a Claude Managed Agents session (beta, Claude API), the client reports the output and ties it to the call by copying the `agent.custom_tool_use` event's id into `custom_tool_use_id` (1 to 128 characters). The id may show up as well in `stop_reason.event_ids` of a `session.status_idle` event, though that event can be much delayed or never sent. The event carrying the output to `POST /v1/sessions/{session_id}/events` is `user.custom_tool_result`.

```json
{
  "type": "user.custom_tool_result",
  "custom_tool_use_id": "<id of the agent.custom_tool_use event>",
  "content": [{ "type": "text", "text": "3 items in stock." }]
}
```